A product manager at a live-events company, Ren, watches an agent type out long answers during demos and asks the developers whether the text can arrive sooner, even at higher cost. In Managed Agents, which is in beta on the Claude API, the `speed` field of the `model` config object selects the inference speed mode.

It has two values. `standard` is the default, and `fast` generates output tokens significantly faster at premium pricing. Not all models support `fast`, and Create Agent (`POST /v1/agents`) rejects an invalid combination at create time, so an unsupported pairing shows up as a failed request.

The developers send `managed-agents-2026-04-01` in the `anthropic-beta` header and fill in a model that supports the mode:

```json
{"name": "demo-host", "model": {"id": "<model that supports fast>", "speed": "fast"}}
```